A developer's school-enrollment helper has Claude fill in web forms. To save time, he runs all tool calls from one turn in parallel, and occasionally a form is submitted before its fields are filled.

With the client toolsets on the Claude API, `browser_toolset_20260801` and `computer_toolset_20260801`, each action is a call to a member tool that the application executes. When a single turn contains several member calls, they form a batch action, and the application runs them in order. He replaces the parallel execution with a loop that takes the `tool_use` blocks in sequence.

His result builder needs one more distinction. Member calls carry a `toolset_name` of `browser` or `computer`, and only the results for member calls echo that field. Results for his own custom tools, such as a student-record lookup, leave `toolset_name` out.